**A stale plugin in a desktop app SSH session**

Kenji, a machine learning researcher, works on a remote GPU server through an SSH session in the Claude Code desktop app. A plugin he installed from a marketplace, and which isn't on his claude.ai account, is stuck on an old version. He updated it on his laptop and saw no change.

For an SSH session the plugin can be on either machine, so he needs two terminals: one on the SSH host in the session's folder, and another on his own computer. He installs Claude Code on any machine that lacks the `claude` command, then runs `claude plugin list` in both.

In each terminal whose list shows the plugin, he updates it once per scope:

```shell
claude plugin update formatter@my-marketplace --scope project
```

A new session in the desktop app then loads the updated version.